**If a turn pauses while a server-side tool call is still pending, is it on me to finish or stitch up that call?**

It isn't. Server tools are run by the Claude API, and under Resumable Messages (beta) the pause shows up as a `pause_turn` response. That response includes `stop_details.resumption` and has no incomplete block, so there is no partial block to repair.

Resume the turn with the response's token. The API then executes each server tool call that doesn't yet have a result, with skipped calls as the exception. If the `pause_turn` response came without a token, follow the Resumable Messages handling for a response that has no token.